A developer inherits 300 test cases for a real-estate listing writer that runs on the Claude API. Each has an "expected" description, and scoring measures closeness to it. Nobody noted who wrote those descriptions.

The first step in auditing this eval is to ask where the ground truth came from and record the answer as a tag. There are three options: human-written, human-verified, or a model's outputs, in which case the tag also names which model.

Provenance changes what the score means. Reference-match scoring compares an output with the stored expected answer. When those expected answers are a model's outputs, that scoring rewards imitating that model, and being right is no longer what gets measured. If the listing descriptions turn out to be generated, a high score shows resemblance to the model that produced them.